Two `unset` commands prepare the terminal for a Docker Compose restore of self-hosted Claude Managed Agents:

```bash
unset ANTHROPIC_BASE_URL ANTHROPIC_API_KEY ANTHROPIC_AUTH_TOKEN
unset CMA_SANDBOX_WORKSPACE_KEEP
```

The first clears three variables whose values Compose would otherwise pass to the server, which uses them for model calls. The second clears a variable whose value in the terminal can turn idle cleanup back on; the restore requires idle cleanup to be off.